**How should my Express-style app keep a Zoom user's token fresh without handling it in every route?**

The token-lifecycle guide in the OAuth skill of the partner-built Zoom plugin (in the anthropics/knowledge-work-plugins repository) recommends an auto-refresh middleware for User OAuth and Device Flow. It loads the user's `access_token`, `refresh_token` and `token_expiry` from the database, refreshes when fewer than 5 minutes (300000 ms) remain, and attaches the valid token as `req.zoomToken` before calling `next()`.

```javascript
const tokenMiddleware = async (req, res, next) => {
  const userId = req.session.userId;
  let { access_token, refresh_token, token_expiry } = await getUserTokens(userId);
  const now = Date.now();
  const expiresIn = token_expiry - now;
  if (expiresIn < 300000) {
    // refresh, save both new tokens, reassign access_token
  }
  req.zoomToken = access_token;
  next();
};
```